**Q: My manager wants to know how people use claude.ai chat, beyond just how many messages they send. What can the analytics API break out per person?**

Twelve counters appear under `chat_metrics`, the claude.ai activity object, in the example response for the Claude API's List User Activity endpoint (`GET /v1/organizations/analytics/users`, Claude Enterprise plan, `read:analytics` scope):

- Messages and conversations: `message_count`, `thinking_message_count`, `distinct_conversation_count`
- Connectors and skills: `connectors_used_count`, `distinct_connectors_used_count`, `distinct_skills_used_count`
- Artifacts and files: `distinct_artifacts_created_count`, `distinct_files_uploaded_count`
- Projects: `distinct_projects_created_count`, `distinct_projects_used_count`
- Shared items viewed: `distinct_shared_artifacts_viewed_count`, `shared_conversations_viewed_count`

Activity recorded while a member had Chat and Cowork unified turned on is reported in a separate object, `chat_cowork_unified_metrics`.